# Decision guide: matching a React Native app to a Zoom Video SDK scenario

A developer planning a mobile app on the Zoom Video SDK for React Native can compare the idea against the scenarios in the Zoom Plugin, the partner-built Claude plugin for Zoom integrations in the anthropics/knowledge-work-plugins GitHub repository. The questions below lead to the plugin's guidance for each case.

**Is it a collaboration app that carries your own brand?** That matches the branded mobile collaboration app. Design the session's interface and user experience yourself, with controls of your own. Handle in-session interactions with chat plus the command channel, the pair that the plugin names for that job.

**Is it for telehealth or support?** The telehealth/support scenario has mobile clients joining secured sessions. For this case the plugin says that camera and microphone permissions, along with consent, should be handled strictly.

**Does it accompany a creator or a live event?** The creator/live event companion fits when audience clients or host clients join custom sessions. Decide which features to enable, since the plugin treats them as selective. The ones it lists are transcription, recording, share and moderation.

**Is it for enterprise operators working in the field?** Enterprise field collaboration covers operators who join task sessions on mobile. Rely on helper modules for the audio/video controls and for remote assistance patterns.

Three of these scenarios also name a session type: secured sessions belong to telehealth/support, custom sessions joined by an audience or host belong to the event companion, and task sessions belong to field collaboration.